nCino Mortgage LO MCP, the Claude marketplace plugin for managing an nCino mortgage pipeline from Claude, is described in its listing as "permission-aware, and fully audited". The listing makes two claims about each action taken through the plugin. First, the action runs against the permissions that the user already has. Second, the action is written to the audit trail.